A successful upload of a new Plugin version does not prove that members of a Claude Enterprise organization are now receiving it. Members get the newly uploaded version only when the Plugin's served version is not pinned, and the upload's response describes the stored version rather than what is being served. Reading the Plugin back settles the question. This is how Create Plugin Version, `POST /v1/organizations/plugins/{plugin_id}/versions`, behaves in the Claude Plugins API, which is not offered to Claude Platform (Claude Console) organizations or to organizations with HIPAA readiness turned on.